On-demand compaction's summarization call takes its configuration from the request that triggers it: the model, the system prompt, the tools and the thinking settings all apply as sent. Tool definitions are read during the call, yet no tool is ever run. This describes the Claude API beta that uses the `compact-2026-09-04` header and the `"compaction": {"type": "summarize"}` parameter to return a conversation summary.